Maintaining Digital Signage for a sub account's Zoom Rooms involves several APIs: ones for adding, updating or deleting content folders and library playlists, ones for updating or deleting content items, one for adding a digital signage URL and one for updating E911 digital signage. The classic Zoom OAuth scope aimed at sub accounts that lists them is `room:master`. The Zoom plugin for Claude (anthropics/knowledge-work-plugins) keeps that listing in its oauth skill's `classic-scopes.md`.